`/add-commerce-flow`, from the commerce-builder Claude Code plugin, installs a flow's skill by copying one directory unchanged from the anthropics/commerce-agents reference into the project's skills directory:

```
shopping-agent/skills/<flow>/
merchant-agent/skills/<flow>/
```

The loader reads `skills/<flow>/SKILL.md`. A scaffolded project parks its unindexed flows under `skills/_staged/<flow>/`, a location the loader does not read, so the command moves that directory up one level. Indexing the flow changes the static prompt, and the commerce-prompt-caching skill says what that costs and when to do it.